A comment left on a design or deck without being sent to Claude can still be seen by Claude, depending on the app version. Older releases of Claude Desktop on third-party (3P) show Claude just the threads that a user sent to it, through **Send to Claude** or `@claude`. Unsent comments become visible too, whenever Claude reads the comments on that design or deck, starting with version 19.56994.0.